**I already know how to write skills for Claude Code. Is there a separate format I need to learn for the Claude Agent SDK?**

You can keep using what you know. The Claude Code skills guide covers authoring in depth, and its guidance holds for Claude Agent SDK sessions too. There, a skill is still a `SKILL.md` file on disk, such as `.claude/skills/<name>/SKILL.md`, and the SDK has no programmatic API for registering one.

Four parts of that guide make good starting points. The frontmatter reference lists every supported field. The part on arguments explains `$ARGUMENTS`, `$0`, and `$1`. Dynamic context injection covers `` !`command` `` lines. The part on choosing where skills load describes each location, plugin namespacing, and which skill runs when two share a name.